A Minecraft-style world-building agent places structures through tool calls for hours and gets condensed several times per session. Three different 400 errors have appeared around on-demand compaction, the Claude API beta (header `compact-2026-09-04`) that returns a summary as a `compaction` block.

The first came after the second summary, when the history held both blocks. A request may carry only one, the newest, which already summarizes the older summary and everything after it.

The second came from compacting mid-action, while the last `assistant` turn ended in a tool call without a result. Send that turn's tool results, then compact.

The third said that a thinking block is `bound to a different conversation`. On a model with preserved thinking, this means a thinking block in the compaction request failed the prefix check. Handle that error in code, then compact.